Consider a Claude API application that fires a cluster of requests close together and then sits idle for hours. The mean spacing may be far longer than the prompt cache's time to live (TTL), yet requests inside each cluster can still land within it. A timestamp TTL-walk simulation or a Poisson-arrival approximation is the better estimator of hit rate. The method to avoid is comparing the average gap to the TTL, since it is blind to burstiness.